HTTP 400 with type `invalid_request_error` covers two `anthropic-workspace-id` mistakes on the Claude API, and the message text separates them. `anthropic-workspace-id header must be a valid workspace ID.` points to a malformed value. A message beginning `This API key is not scoped to a workspace, so this request must include the anthropic-workspace-id header with the ID of the workspace to use.` means that an organization-scoped Developer API key was used without the header. Resolve the second by adding the header or by using a key scoped to a workspace.